**Passing the browser toolset in `tools`: Python versus TypeScript**

*Porting my hand-written browser agent loop from Python to TypeScript. I assume `tools: [browser]` carries over unchanged?*

That line changes. With the beta browser toolset class and no tool runner (the SDK helper that runs the loop for you), the Anthropic Python SDK takes the toolset instance directly, while the TypeScript SDK takes the serialized form from `toJSON()`.

```python
response = client.beta.messages.create(
    model="claude-opus-5-6",
    max_tokens=1024,
    tools=[browser],
    messages=messages,
)
```

```typescript
const response = await client.beta.messages.create({
  model: "claude-opus-5-6",
  max_tokens: 1024,
  tools: [browser.toJSON()],
  messages
});
```

In both snippets, `browser` is an instance of your driver, a subclass of `BetaAbstractBrowserToolset20260801`. Keep that instance around in TypeScript, because you still answer each of Claude's browser calls with `await browser.toolResult(call)`.